**The `expectedResource` option of `requireBearerAuth`**

`expectedResource` is an option of `requireBearerAuth` in the Model Context Protocol (MCP) TypeScript SDK. It refuses a token when your verifier reports a different resource, or reports none. The option never looks at the token itself, so it can't replace the `audience` option of the `jose` function `jwtVerify`, which must stay. `expectedResource` requires `@modelcontextprotocol/express` 2.0.2, and earlier versions ignore it.

```typescript
const requireAuth = requireBearerAuth({
  verifier: { verifyAccessToken },
  requiredScopes: ["mcp:tools"],
  expectedResource: MCP_SERVER_URL,
  resourceMetadataUrl: getOAuthProtectedResourceMetadataUrl(MCP_SERVER_URL),
});
```